**Why a generated page may look plain**

Ordinary typefaces, a default palette and spacing that is merely adequate can show up in the first version of a generated webpage. The remedy is to change how the request is phrased, since trying other prompting techniques leads to more variety in the design. The plain look reflects something Claude sometimes does, which is to lean toward functional design choices.